`delete:compliance_user_data` is the scope a Compliance Access Key needs to call the Claude Compliance API's `DELETE` endpoints on chats, files, projects or code artifacts. It is kept separate from `read:compliance_user_data` so that read-only audit keys cannot delete content. A key lacking it gets this 403 `permission_error`, and the fix is a new key with the delete scope selected:

```text
Missing required scopes. Got: ['read:compliance_user_data'] Needed: ['delete:compliance_user_data']
```